**Pre-launch checklist: exposing an MCP server to Anthropic services**

An MCP server receives tool calls that Anthropic sends from its fixed outbound IP addresses. Work through these items before launch.

1. **Find out whether anything filters incoming connections.** If no firewall or IP allowlist limits connections from Anthropic services such as MCP connectors, leave the network as it is and skip to item 4.

2. **Where a filter exists, add both outbound IPv4 ranges.**

   ```text
   160.79.104.0/21
   153.61.208.0/20
   ```

3. **Confirm that the second line is really there.** An allowlist holding `160.79.104.0/21` by itself is incomplete. Every kind of traffic that Anthropic lists can arrive from a second range as well, either `153.61.208.0/21` or `153.61.216.0/21` depending on the kind. Both sit inside `153.61.208.0/20`, so that one entry handles the pair.

4. **Give the server an access control other than the source address.** Every Anthropic customer's requests leave from the same ranges. A matching address tells you that the request came through Anthropic and says nothing about which customer is behind it.

5. **Search the proxy and firewall configuration for TLS fingerprint matches.** JA3 and JA4 are fingerprints of a client's TLS connection. Remove any rule that relies on one to recognize Anthropic, because a software update on Anthropic's side can alter the fingerprint at any time.

6. **Record the outcome.** Note which of the two situations in item 1 applied, so that whoever adds a firewall later knows that items 2 and 3 then become necessary.